**Q: Do I need a paid plan and a phone to talk with Claude out loud?**

Neither is required. Voice mode, the spoken conversation where you talk and Claude talks back, is available on every plan. It was built first for phones, on iOS and Android, but you can also use it on the web and in the desktop app.

Your plan does affect what voice mode can do. The more capable models and tool connections (the ability to pull from apps you've connected to Claude) are included in voice mode only on paid plans. Without a paid plan you can still hold spoken conversations, but those two extras aren't part of them.